An operations manager for an online shop is uneasy about letting an AI assistant work on the servers' defenses. Her worry is specific: a loosely worded request from someone on her team might wipe out the security tool's accumulated decisions or alter the firewall before anyone has had a chance to object.

Her team uses CrowdSec, and the CrowdSec skill for Claude addresses this concern. According to its listing in the Claude marketplace, the skill enforces safety confirmations before destructive operations. The listing gives two examples of such operations: purging all decisions and mutating firewall state. Both are the cases she had in mind.

By the listing's account, a team member still describes the task in natural language, and when the task involves a destructive operation like these, the skill requires a confirmation before the operation goes ahead.